The regatta has been called off because of a storm warning, but the sailing club's Ruby app has already sent Claude a bulk job to write a preview for every crew. Nobody needs them now. The developer closed the terminal and wonders how to call off the job itself.

It is a Message Batch, and the Claude Ruby SDK cancels one by its ID:

```ruby
client.messages.batches.cancel(batch.id)
```

This is one reason to store the `id` that `client.messages.batches.create` returns, especially as a batch can take up to 24 hours. When the ID wasn't saved, `client.messages.batches.list.auto_paging_each` goes through the existing batches.

Code that reads results with `results_streaming` should allow for the result type `:canceled`, which exists alongside `:succeeded`, `:errored` and `:expired`. All four are Symbols.